**Upgrade log: moving a research agent from Claude Opus 4.5 to Claude Opus 4.6**

*Starting point.* The agent called the Claude API with `claude-opus-4-5-20251101`, a model that is deprecated on Anthropic-operated platforms and offers only manual extended thinking (`thinking: {"type": "enabled", "budget_tokens": N}`). It relied on interleaved thinking, in which Claude thinks between tool calls and weighs each tool result before choosing its next step. Manual mode needs a beta header for that, so every request carried `interleaved-thinking-2025-05-14`.

*First plan, rejected.* We considered changing only the model ID to `claude-opus-4-6`, since Claude Opus 4.6 still accepts legacy manual extended thinking. The request would have lost the behavior we wanted. The header works on Claude Sonnet 4.6 (where it is deprecated), Claude Opus 4.5, Claude Sonnet 4.5 (retired, except on Amazon Bedrock `bedrock-runtime`) and Claude Haiku 4.5. Claude Opus 4.6 is absent from that list, and only adaptive thinking interleaves on it.

*Adopted plan.* Requests to Claude Opus 4.6 send:

```json
{"model": "claude-opus-4-6", "thinking": {"type": "adaptive"}}
```

The other request fields, such as `max_tokens`, `tools` and `messages`, are left out of this excerpt. In adaptive thinking Claude determines when and how much to think, and interleaving is automatic, so the header was removed.

*A setting that went away.* The old configuration had a `budget_tokens` value above `max_tokens`, which a reviewer flagged as a bug. It was valid. The usual rule keeps `budget_tokens` below `max_tokens` to leave room for the response, but with interleaved thinking the budget covers all thinking blocks in one assistant turn, a whole tool-use loop, and may be the larger number. Adaptive thinking has no token budget to carry over. Depth is steered with `effort`, for example `output_config: {"effort": "medium"}`.